The task board at a music-school management startup has four cards in no particular order: "get Terraform code", "sign terms", "ask Anthropic", "connect projects". The startup serves Claude to schools from Google Cloud and wants their retained prompts and responses in its own bucket.

The cards describe getting access to Enterprise Frontier Safeguards (EFS) on Claude models on Google Cloud (Google managed), a beta (Preview) feature. The work happens once, in this sequence:

1. Link every project that will be used in Anthropic's Verification Portal. If the buckets or encryption key live in a different project from the one that calls Claude, link that one too.
2. Ask the Anthropic account team to approve the organization as an EFS platform.
3. Accept the EFS terms for customer use when the account team asks.
4. After approval, receive the Terraform module for the buckets from the account team.